If you want to approve each Google Drive change Claude makes, such as creating a file, look for an option reading **Manual** or **Manually approve**; both labels name the same choice. On a phone, in Claude for iOS or Android, you reach it by selecting **+**. The option belongs to the **Permission mode** setting, which not every message box shows. Where it is present, pick the manual option before making your request through the Google Drive connector.